**I don't want an SDK dependency. Can I call Claude Managed Agents on Amazon Bedrock over plain HTTP, and what has to exist on the AWS side first?**

Yes. AWS's guide to Claude Managed Agents links to a REST API reference for use without an SDK. Requests go to Amazon Bedrock and are signed with your AWS credentials.

That guide is also where setup starts, because it holds the integration details. Follow it to prepare three things before you begin: your AWS account, your IAM roles, and the sandbox, which is where the agent's built-in tools run. The guide is at `https://docs.aws.amazon.com/bedrock/latest/userguide/claude-managed-agents-bedrock.html`. Claude Managed Agents on Amazon Bedrock is a beta that AWS operates and bills.